**Q: Should we prefix skill names per team so nothing gets dropped when several sources feed one session?**

A clash doesn't drop anything. A Claude Managed Agents (beta) session can combine skills attached through the agent's `skills` array (`Skills` in C# and Go) with skills discovered in mounted GitHub repositories, and they work alongside each other.

If a repository skill has the same name as an attached skill, both stay available. The same holds when the matching name comes from a different mounted repository. The agent receives each of the same-named skills with its own path, so prefixes aren't required to keep them all in the session.